A platform engineer wants to map which code repositories each new coding agent works on by default. One agent was granted a large share of the company's repositories, yet his report stops at exactly 100.

The report reads `default_source_urls` from `ccr_agent_created` activities, which the Claude API's compliance activity feed (`GET /v1/compliance/activities`) records when a Claude Code agent is created. That list holds at most 100 entries. When more repositories were granted, the boolean `default_source_urls_truncated` is true, and he should mark that row as incomplete:

```python
urls = activity.get("default_source_urls", [])
incomplete = activity["default_source_urls_truncated"]
```

The URLs may also look shorter than the ones that were configured. Each is reduced to scheme, host and path, so credentials and query parameters are never included, and he should match them against his repository catalog on those three parts.